# Clearing instructions compared with detaching: two ways to pull back a Claude Tag Bundle

Suppose a Bundle's guidance no longer suits one Slack channel. A Bundle is a named set of access for Claude with optional instructions, and each place where it's attached is a Bundle target. The Claude Tag API (beta, for Claude Enterprise organizations only) offers two operations that look like fixes, and their reach differs.

| | Clear the instructions | Detach the Bundle |
|---|---|---|
| Request | Update the Bundle with an empty string for `instructions` | Delete one Bundle target |
| Reach | Every channel and workspace where the Bundle is attached | That single attachment |
| Running sessions | Don't get the change, which reaches only sessions started afterward | Are told that their access changed, but might keep the plugins and instructions |

Clearing is a one-field update in Python:

```python
client = anthropic.Anthropic()

bundle = client.beta.organization.claude_tag.bundles.update(
    "capp_011CZkZjLP1cWxj5EtMmdgbq",
    instructions="",
)
```

Its reach is wide because a Bundle has one instruction text that all of its attachments share. Emptying it for the sake of one channel empties it for the others. The channel's own instructions and the workspace's own instructions are separate from the Bundle's text.

Detaching has the opposite risk: it can remove too little. Claude keeps the Bundle's access through any remaining attachment. If the Bundle is also attached to the channel's workspace, deleting the channel's target leaves Claude able to use it in that channel.

To give guidance to one channel alone, change that channel's Claude Tag settings instead of the Bundle.